**How to write down the pass conditions before spending on eval runs**

Two commitments belong on paper in advance when you use an eval to cut the cost of a Claude-powered app. One precedes the prompt-cleanup round, and the other precedes the last confirmation run. Below, a cell is one tested combination of model and effort level, and the incumbent is the configuration that a candidate has to beat.

**1. Name a cost bar for the cleaned prompt.** An audit identifies a prompt's defects but cannot price them; that takes measurement. Record a falsifier such as: "if the cleaned prompt does not come in under a named cost bar, the prompt lever is exhausted here, say so." A miss then becomes a recorded finding that closes the lever, instead of grounds for more edits.

A registered prediction also survives noisy data. In one measured experiment the cleaned cell was predicted to be about 32% cheaper, and both cleanup cells finished above the ceilings of their pre-registered 80% cost intervals. Both were also inside the cost spread that the incumbent later showed across identical-config runs. The apparent cost increase was therefore within noise, but the missed interval was solid.

**2. Register three adoption gates for the confirm.** All must pass:

- Quality band: the held-out score stays within a stated band of the incumbent.
- Cost margin: the candidate is strictly cheaper beyond a registered margin, at the stated pricing basis.
- Mechanism: the predicted cause, such as fewer tool calls, shows up in the measurements.

**3. Fire the confirm afterward.** Once the prompt work and any promotion of a cheaper cell are done, re-sample effort around the chosen point at n>=3, on held-out cases if any exist. This run tests model, prompt and effort jointly, and its result is the figure you report.